**`VectorStoreIndex.from_documents` in the Claude Cookbook LlamaIndex RAG notebook**

`VectorStoreIndex`, imported from `llama_index.core`, performs the indexing step in the Claude Cookbook notebook "RAG pipeline with LlamaIndex" (Python, March 1, 2024). Its `from_documents` method takes the loaded documents and returns an index, saved as `index`. In this retrieval-augmented generation (RAG) pipeline with Claude, indexing follows loading and precedes creation of the query engine.

```python
from llama_index.core import SimpleDirectoryReader, VectorStoreIndex

documents = SimpleDirectoryReader("./data/paul_graham").load_data()
index = VectorStoreIndex.from_documents(documents)
```